The text report written when an eval hill-climb ends is a brief account of how tuning a Claude-powered app against its fixed eval turned out. Its location depends on whether a pull request is wanted: if so, the report goes in the PR description, and if not, it goes in a markdown file. It is produced in parallel with the other closing artifacts and serves as a companion to `report.html`, which it does not replace.